Insurance brokers use a small firm's tool to draft renewal proposals. The firm's developer runs a cheap, fast model because the proposals are long, but he has bolted on a second service that calls a stronger model whenever a draft needs direction, then splices the answer back in by hand.

The Claude API's advisor tool, currently in beta, covers this need. It is a server-side tool that pairs two models in one request: a faster, lower-cost executor and a higher-intelligence advisor that gives strategic guidance mid-generation. The request's top-level `model` is the executor, and the tool definition names the advisor:

```json
{
  "model": "claude-haiku-5-5",
  "tools": [
    {"type": "advisor_20260301", "name": "advisor", "model": "claude-opus-5-5"}
  ]
}
```

The advisor must be at least as capable as the executor, or the request returns `400 invalid_request_error`.